**Q: I'm reading the k12-lesson-differentiation science worksheet template. How does it keep task wording from drifting between tiers?**

The template in Anthropic's `k12-lesson-differentiation` skill pulls tasks from shared content one at a time. For task N it uses this block, followed by a workspace block:

```json
{"type": "from_shared", "key": "tN", "label": "N"}
```

The text of investigation and CER (Claim, Evidence, Reasoning) tasks is therefore identical on all three tiers and is never re-typed. At most one scaffold block, worded "For Task N — ...", sits directly above a task, and only on the Below tier. Tier-only add-ons, such as the Above tier's "Go further" extension, get their own headed sections. Writing space after each task is automatic, so answer boxes are not added for tasks.